**`source`: the citable part of a Claude document block**

`source` is the field of a Claude API `document` block that holds the document's content, and the citations feature cites only from that content. The optional `title` and `context` fields are passed to the model too, but they are never used as cited content.

```json
{
  "type": "document",
  "source": {"type": "text", "media_type": "text/plain", "data": "Refunds take five days."},
  "title": "Store policy",
  "context": "Applies to online orders.",
  "citations": {"enabled": true}
}
```

In this block, "Refunds take five days." can be cited, while "Store policy" and "Applies to online orders." cannot.